Tomás maintains data pipelines for a university research lab that uses Claude through Google Cloud. His helper function builds addresses by joining a hostname to a short path, and he wants to reuse it to look up the request caps on the lab's workspace.

On Google Cloud (Anthropic managed), the List Workspace Rate Limits endpoint (in the Claude API's beta reference) needs a prefix between the host and the usual path. The GET request goes to:

```
https://claude.googleapis.com/v1/projects/$ANTHROPIC_GOOGLE_CLOUD_PROJECT/locations/global/claudeOrganization/invoke/v1/organizations/workspaces/$WORKSPACE_ID/rate_limits
```

The prefix holds the Google Cloud project in `$ANTHROPIC_GOOGLE_CLOUD_PROJECT`, the location `global`, and the segment `claudeOrganization/invoke`. After it comes the standard path, `/v1/organizations/workspaces/{workspace_id}/rate_limits`, unchanged from `api.anthropic.com`. The URL therefore contains `/v1` twice. Tomás sets his helper's base to everything through `invoke`, appends the standard path, and authenticates with a bearer token from `gcloud auth application-default print-access-token`.